Nine Claude models have the computer use tool (screenshot, mouse and keyboard control of a desktop) available outside beta on both Bedrock offerings: Claude Fable 5.1, Fable 5, Mythos 5.1, Opus 5.5, Opus 5, Opus 4.8, Sonnet 5.5, Sonnet 5 and Haiku 5.5. For five other non-beta models, the choice of offering matters. A project that wants Claude Opus 5.6, Sonnet 5.6, Fable 5.2 or Mythos 5.2 finds it listed on Amazon Bedrock (bedrock-runtime) but not on Amazon Bedrock. Claude Mythos 5 is the reverse case, listed on Amazon Bedrock and missing from bedrock-runtime.